More than seven million web and native mobile apps, built by more than six million users: those are the figures Anthropic's customer case study gave for Bubble. The company offers a no-code platform for AI app development, and the Claude case study classifies it by industry as software, by size as a startup, and by location as North America.